**One service on Lambda, another in an EKS pod**

Where a workload runs decides how it can get an identity token for Claude API Workload Identity Federation. A Lambda function, EC2 instance or ECS task is not a pod, so it calls the AWS STS `GetWebIdentityToken` API. Code inside an EKS pod may make the same call, or it may skip STS and read a token that Kubernetes places on disk. This second option saves two AWS configuration steps and works only within a pod. It is called the projected service-account token path.